A bicycle shop's e-commerce manager, Anders, has a batch of tracking edits from a contractor waiting to go live. He wants to know precisely what differs from the current setup, which edits are risky, and how to undo them if something breaks.

Google Tag Manager Skills by PaidSync.ai, a Claude marketplace plugin from PaidSync, has a skill named `gtm-publish-review` for the moment before publishing. It reviews a Google Tag Manager change ahead of its going live and plans the way back, which PaidSync calls rollback. The review compares a workspace or version with the live version and covers what it adds, removes or changes. It also covers the risk of each item and a preview test.

Those parts line up with what Anders asked: the comparison shows the differences, the per-item risk shows where to look closely, and the rollback plan covers the undo.